**Q: Looking at a Claude Code hooks config for the first time. There's `hooks` inside `hooks`. What goes in the inner one, and does it have to be a shell script?**

Each object in the inner `hooks` array is a hook handler, the thing that actually runs when the matcher beside it matches:

```json
{
  "matcher": "Edit|Write",
  "hooks": [
    { "type": "command", "command": "/path/to/lint-check.sh" }
  ]
}
```

A shell command is only one of five handler types, chosen with the `type` field:

* `"command"` runs a shell command.
* `"http"` posts the event to a URL.
* `"mcp_tool"` calls a tool on a configured MCP server.
* `"prompt"` sends a prompt to a Claude model.
* `"agent"` spawns a subagent, and is experimental.